A cheaper line on the cost chart tempts the maker of a game-balance simulation advisor. The product runs on a higher Claude model tier at medium effort, and the mid tier at the same effort would cost less per eval case.

In a model × effort cost walk on the Claude API, lower cost only earns a configuration a test. To replace the incumbent, the cheapest passing setup so far, it must also clear the quality floor registered before the search began. A measured frontier-hard migration shows the two conditions splitting: the mid tier's medium-effort cell came in under the incumbent's cost but failed the eval badly, so the higher tier at medium effort kept its place.

The advisor's maker should run the candidate on the product's own eval and switch only on a pass. A result inside run-to-run noise of the floor, pass or fail, gets repeated.